Separating requests into two groups is how a company building on Claude offers zero data retention (ZDR) on the models that its terms cover. The split follows whether the end customer, one of the company's own customers, is eligible. A workspace for each group is one way to do it.

| End customers | Data retention for their requests |
| --- | --- |
| Eligible | ZDR |
| Not eligible | Standard |